`zoomSdk.getSupportedJsApis()` is the Zoom Apps SDK call that reports which APIs a Zoom App can use at runtime. Its result carries a `supportedApis` list, which the app can test by API name. The running-contexts guide of the zoom-apps-sdk skill, part of the partner-built Zoom plugin for Claude in anthropics/knowledge-work-plugins, recommends this check because not all APIs are available in every running context. A running context is the surface of the Zoom client where the app is loaded, such as `inMeeting` or `inMainClient`.

```javascript
const { supportedApis } = await zoomSdk.getSupportedJsApis();
```